A version string, an array of beta values and a workspace ID string can each accompany a request for a single model on the Claude API. All three travel as optional headers on the beta Get a Model endpoint (`GET /v1/models/{model_id}`). The version string is sent in `anthropic-version`, the array of `AnthropicBeta` values is sent in `anthropic-beta`, and the workspace ID string is sent in `anthropic-workspace-id`.